To augment their teams' goals, Asana employees each receive a list of recommended agents, while the design of the teams stays with humans. The agents correspond to types of work, with campaign coordinator, campaign analyst, work intake specialist, project manager, insights analyst, and content writer among the examples. Research by Asana into how its customers do each kind of work informs the pre-built skills, and needed integrations such as a document drive or HubSpot are included. Asana's AI agents are built on this role-based approach.